Automated review of Claude traffic sometimes flags transcripts as possible misuse when a platform serves end customers on Amazon Bedrock with Enterprise Frontier Safeguards (EFS). A person then has to look: the holder of the storage bucket, platform or end customer, should go through the flagged transcripts and investigate. The list of those transcripts shows up in the bucket itself, as a file under the `review-cases/` prefix. That file is the Case file of an EFS Safety Case.